A nurse educator is preparing a training handout and wants an AI assistant's answers to point to real journal articles that she can look up herself. An answer with no references is of little use to her, because her colleagues will ask where each statement came from.

Wiley Scholar Gateway, a connector listed in the Claude marketplace, addresses this need. A connector adds an outside service to Claude. According to its listing, Wiley Scholar Gateway enables Claude to generate responses grounded in peer-reviewed sources, with verifiable citations and DOI links. A DOI is an identifier assigned to a publication, so a DOI link leads her to the cited paper.

To set it up, she opens the Wiley Scholar Gateway page in the Claude marketplace and selects "Add to Claude", which opens in a new tab.